**We use the Google managed flavor of Claude on Google Cloud. Are progress updates limited to the Anthropic managed one?**

Both forms have them. Progress updates, the notes that supported models such as Claude Sonnet 5.5 write between tool calls, are in beta on Claude Models on Google Cloud (Google managed) and on Claude Models on Google Cloud (Anthropic managed).

The status is beta on the other supported platforms as well: the Claude API, Amazon Bedrock, Amazon Bedrock (bedrock-runtime), Claude Platform on AWS and Microsoft Foundry. The beta's name is `thinking-display-updates-2026-08-18`, and on bedrock-runtime you send it in the request body's `anthropic_beta` array.

The feature is also eligible for zero data retention (ZDR), with restrictions that apply to Covered Models.